Twenty-five results by default, and never more than 100, is the range that `max_results` allows when looking up trials through the clinical trials MCP server. Unless `status` is set to "active", "completed" or "all", the search uses "recruiting". A query can also be narrowed by disease or condition, by drug, device or treatment, by sponsor or collaborator name, by city, state or country, and by phase ("early_phase1", "1", "2", "3" or "4"). The tool is `search_clinical_trials`, available to the clinical-trial-protocol-skill in Anthropic's Life Sciences Marketplace for Claude Code.